Sunita Chua teaches a weekend programming class and helps her students install Claude Code on their laptops. One of them signs in with a Claude account and notices the sign-in asking for access to something she hadn't expected, her plugins on claude.ai. She asks Sunita whether something has gone wrong.

Nothing had gone wrong. Claude Code 2.1.273 changed sign-in with a Claude account so that it also requests access to the user's claude.ai plugins. The extra request is part of that release's sign-in flow, added alongside what sign-in already asked for. Sunita can tell her student that on Claude Code 2.1.273 this plugin access request is expected when signing in with a Claude account.